"What should this thing print?" A developer at a freight company has an empty script open beside the test cases for a shipment-category classifier on the Claude API. He wants a summary of the data's condition before trusting any score.

The first tier of the case-set audit in Anthropic's eval health checklist specifies the output. The script loads every case and reports five things:

1. The rate of exact duplicates and of near duplicates.
2. The balance across labels or categories.
3. The length distributions of prompts and of expected answers.
4. Schema validity, with counts of missing fields.
5. Rows that are obviously malformed.

For the freight data, item 2 would show whether one shipment category dominates, and item 4 would count the cases that have no expected label. Because the script covers the full set, it catches skew, duplicates, truncation and broken rows at any size.